**My stream handler only expects text and tool calls. Is that enough?**

I assumed that `content_block_start` in the beta Claude Messages API opens either a text block or a tool use block. Are there other kinds?

**Answer:** Those are only two of 18 kinds that the `content_block` field of a `content_block_start` event can hold. The full set is:

- Text, thinking and redacted thinking
- Tool use and server tool use
- Web search result, web fetch result, advisor tool result and tool search result
- Code execution result, bash code execution result and text editor code execution result
- MCP tool use, MCP tool result and MCP tool listing
- Container upload, compaction and fallback

In the beta schema, these objects have names such as `BetaTextBlock`, `BetaServerToolUseBlock`, `BetaAdvisorToolResultBlock`, `BetaCompactionBlock`, `BetaFallbackBlock` and `BetaMCPToolListingBlock`.